**Side by side: the cache probe and progressive disclosure on the Claude API**

Two ideas sit next to each other in Claude API cost work, and they do different jobs. One is a measuring script and the other is a rule for building requests.

| | Cache probe | Progressive disclosure |
|---|---|---|
| What it is | A scratch script that sends one representative request twice, byte-identical | The guiding rule for trimming input tokens |
| Core idea | See whether the second request reads from the prompt cache | Send what the task needs and let the model fetch the rest |
| When it helps | No usage history exists to read | Requests carry material that the task may not use |
| How it is delivered | Together with the caching change, so the developer can run it before and after | As separate techniques, such as moving a large document behind a tool or skill |
| Main caution | Each run spends real tokens and may execute the project's tools | Every technique has cases where it should be skipped |

The skip cases deserve attention. A large reference document should stay in the prompt when most calls consult most of it, because a document in the cached prefix is cheap. It should also stay when the eval shows misses on cases that depend on rules the model now has to look for. Tool search with `defer_loading` pays once tool schemas pass roughly 10K tokens, and below that the search step is overhead.

The probe's caution has practical consequences as well. It runs only with approval, and it points at a scratch environment if the request's tools mutate state.